The bar-prep-questions skill in Anthropic's claude-for-legal law-student plugin loads the student's profile from this file:

```
~/.claude/plugins/config/claude-for-legal/law-student/CLAUDE.md
```

It reads four things there: bar jurisdiction, exam format (NextGen, traditional UBE or state-specific), weak subjects and prep course. If the exam format is missing, the skill runs its exam-type gate, a step that asks the student before any questions are generated. If a jurisdiction is given, it labels questions by the body of rules that governs them and flags divergences explicitly.